The `"tool_use"` value of `stop_reason` appears in a Claude Messages API response when Claude calls a client tool, which is a tool that runs in the developer's application. Such a response carries one or more `tool_use` blocks, so the application should allow for several calls. The next move belongs to the developer's code, which performs the requested operation and sends the output back to Claude as a `tool_result`.